A CircleCI customer's CI (continuous integration) configuration already describes its build environment. That existing description makes it possible to recreate the environment as a sandbox in which Claude has access to the right dependencies and tools. Logs are supplied to Claude as context when a build fails, while results from earlier runs are supplied when the work concerns tests. This is how CircleCI's autonomous agent Chunk equips Claude for a task.